Raising or lowering the amount of a workspace-level API spend limit is logged by Anthropic's Compliance API, and the entry is available from `GET /v1/compliance/activities`. The old threshold can be read from `previous_limit_usd` and the new one from `limit_usd`; both are optional and expressed in USD cents. The activity type for such an amount change is `workspace_spend_limit_updated`.